`"refusal"` marks a declined turn in Claude Managed Agents (beta, on the Claude API and Claude Platform on AWS) when it appears in either `stop_reason.type` or `stop_details.type` on the `session.status_idle` event. One field isn't enough. A turn that a safety classifier refused can report `stop_reason.type` `"end_turn"`, and it can have a `null` `stop_details`. This Python function takes the event as a dictionary parsed from JSON:

```python
def turn_was_refused(event: dict) -> bool:
    details = event.get("stop_details")
    if details is not None and details["type"] == "refusal":
        return True
    return event["stop_reason"]["type"] == "refusal"
```